Forty-five minutes of building, with staff from both Tenex and Anthropic present on the call to clear obstacles, is meant to leave each participant with something real for their job. The tools in use are Claude itself, Claude for Excel and PowerPoint, and connectors that reach Jira, Slack, Salesforce and Google Workspace. This hands-on block belongs to the Virtual Claude Workshop.